**A pairing session: is `public` a promise?**

Dana and Luis were adding Claude to a .NET reporting tool through the Anthropic C# SDK, the `Anthropic` NuGet package. Luis had been reading the SDK's code in its GitHub repository, https://github.com/anthropics/anthropic-sdk-csharp.

**Luis:** There's a helper in here that does what we need. It isn't documented anywhere, but it's marked `public`, so I can call it.

**Dana:** The compiler will let you. Whether it survives the next update is a different question.

**Luis:** The package follows semantic versioning, doesn't it? Breaking changes wait for a new major number.

**Dana:** It generally follows the SemVer 2.0.0 conventions, and "generally" leaves room for two kinds of backward-incompatible change in a minor version. One kind is a change to library internals that are technically public but aren't intended or documented for external use. The other is a change that isn't expected to impact the vast majority of users in practice.

**Luis:** My helper sounds like the first kind.

**Dana:** If it's an internal that was never meant or documented for outside callers, yes. A minor release may change it incompatibly, however accessible it is from our code.

**Luis:** Then can we trust upgrades at all?

**Dana:** Backward compatibility is taken seriously in this SDK, and the aim is that we can count on a smooth upgrade. Those two exceptions are the limits of that aim. Calling an undocumented internal puts us inside the first one by our own choice.

**Luis:** So what we've written already, building a `MessageCreateParams` and passing it to `client.Messages.Create`, is on firmer ground.

**Dana:** That's documented usage, so the internals exception doesn't cover it. Let's write the small helper ourselves.